**Q: My understanding is that business-pulse, the skill in Anthropic's Small Business plugin, compares TikTok ad performance week over week and shows it next to sales. Is that accurate?**

That's accurate, provided TikTok Ads is connected. The business-pulse skill's Ads section reports three metrics: ad spend, results and cost per result. They come from TikTok reporting through the `report_integrated_get` tool. The comparison window is the last 7 days against the prior 7 days, and the figures sit beside the sales trend in the report. When TikTok Ads is not connected, the skill omits the Ads section entirely.